Adspirer Retail Media Ads is a Claude marketplace plugin in which campaigns are created through conversation, not dashboards. The user states an objective, and the plugin turns it into campaigns of three types: Sponsored Products, Sponsored Brands and Sponsored Display. Its listing offers "grow units sold while holding ACoS under 20%" as a sample objective, ACoS being one of the advertising metrics the plugin tracks. After the campaigns are built, the plugin keeps optimizing them with the user's sign-off.